**Shell script, no SDK. Which hostname do I hit for Claude on Agent Platform?**

The hostname depends on the endpoint type you want from Claude Models on Google Cloud (Google managed):

| Endpoint type | Host |
| --- | --- |
| Global | `aiplatform.googleapis.com` |
| Multi-region, `us` | `aiplatform.us.rep.googleapis.com` |
| Multi-region, `eu` | `aiplatform.eu.rep.googleapis.com` |
| Regional | `{region}-aiplatform.googleapis.com` |

For a regional call, substitute the region name into the pattern, so `us-east5` becomes `us-east5-aiplatform.googleapis.com`. Regional endpoints serve Claude Sonnet 4.6 and earlier models only.

In a cURL request, the endpoint type sets two parts of the URL: the host and the `locations` segment. If your script switches endpoint types, it has to account for both parts, not only the hostname.